A Claude API response may begin with a result block, such as `web_fetch_tool_result`, whose `tool_use_id` points to a `server_tool_use` block in the previous response. New content comes after it, along with a new `stop_reason`. This shape appears when Claude directly called an Anthropic-run tool together with a client tool and the application has just returned its `tool_result` blocks. Those results joined the assistant turn, which had stayed open, and the leading block is the output of the deferred server tool.